Who actually submits payroll? The owner does, whether the business uses Gusto or QuickBooks Payroll. Claude does not call Gusto's `run_payroll`. For QuickBooks Payroll, the connector can read the roster, rates, schedules, readiness and last run but cannot write a staged run, so Claude delivers a validated run sheet for the owner to enter; the skill calls that what the connector holds today, not a lesser path. These are the terms of payroll-prep in Anthropic's small-business plugin.